**Q: I'm new to financial modeling and I keep seeing colored numbers in spreadsheets. Does the initiating-coverage skill in anthropics/financial-services say what the colors should mean?**

A: It does. The quality checklist for the initiating-coverage skill, part of the equity-research plugin, assigns three text colors in the Excel financial model. Blue text marks hardcoded inputs, meaning values typed directly into a cell. Black text marks formulas. Green text marks links to other sheets in the workbook. The same formatting group has two further items that are checked before an initiation report is delivered: professional formatting with borders and shading, and clear section headers and labels.